An accountant at a small firm is told that her laptop will be rebuilt next week. She has months of conversations with Claude in Excel, several skills she uploaded, and settings she tuned, and she assumes Anthropic keeps a copy in the cloud.

It does not. The Claude Office add-in keeps chat history, uploaded skills, MCP registrations, memory and settings in browser storage on the user's own machine. Anthropic does not back up this data and cannot restore it into the add-in.

Her administrator's tool for this is the `export-data` command of the `claude-for-msft-365-install` plugin, published in Anthropic's anthropics/financial-services GitHub repository. It covers exporting a copy of a user's add-in chat history, skills, MCP registrations and settings before a machine is rebuilt, using one script for macOS and another for Windows.